**Starting installation settings of an API-created plugin**

Installation settings, which control who can use an organization-owned plugin, are empty on a plugin newly created through the Claude Enterprise Plugins API. With none of its own, the plugin inherits the default of its marketplace. That default is `not_available`, which hides the plugin, unless someone has set a different one. Group-level settings last only as long as the group does: deleting a group removes its settings from every plugin.